A grant-writing assistant has two tickets in the same sprint: adopt Claude's Resumable Messages, and stop paying to cache long proposals twice when a refused request moves to another model. The developer plans to turn on `resumption` and also pass along the refusal's credit token.

Those two mechanisms can't share a request. Fallback credit, a Messages API beta (`fallback-credit-2026-07-01`), normally works by copying a refusal's `fallback_credit_token` onto the retry. Once a request turns on `resumption`, it can't send `fallback_credit_token`. Its refusals also return `null` in both `fallback_credit_token` and `fallback_has_prefill_claim`, the flag that otherwise signals a partial answer can be continued.

The saving is still reachable. For requests that use Resumable Messages, the path is to retry on another model with the resumption token, which gives the same credit. The second ticket therefore needs no credit-token code for those requests.